**Why a systemd-managed runner has a task limit you never set**

A Claude Code self-hosted runner started as a systemd unit has a process and thread limit even when nobody configured one. By default that limit is 15% of whichever is lowest among `kernel.pid_max`, `kernel.threads-max`, and the root cgroup's `pids.max`, the file that stores a cgroup's limit. The value comes from `DefaultTasksMax`. To replace it with your own number for that one unit, threads included, set `TasksMax` on the runner's unit. This applies to self-hosted environments, the Team and Enterprise public beta that runs cloud sessions on runners inside your network.